The hookify plugin, from Anthropic's claude-plugins-official repository, replaces the editing of complex `hooks.json` files with lightweight markdown files. A rule is one such file. Its YAML frontmatter, the block between the two `---` lines, defines the patterns to watch for, and the markdown body beneath is the message shown when the patterns match. No coding is required, because the user just describes the behavior.

```markdown
---
name: warn-debug-code
enabled: true
event: file
pattern: console\.log\(|debugger;|print\(
action: warn
---

🐛 **Debug code detected**

Remember to remove debugging statements before committing.
```